**Tool figures reused and credited**

A reader of the final answer could tell where its population numbers came from. Claude repeated the values supplied by the Wolfram Alpha LLM API, listing 1.43 billion people each for India and China and 278 million for Indonesia, exactly as in the tool's `Result:` section. This happened in the April 3, 2024 Claude Cookbook recipe that gives Claude a `wolfram_alpha` tool through the Python SDK, with `claude-haiku-5-5` as the configured model. The credit to the tool came in the answer's first words, which were "According to Wolfram Alpha,".